"For a lot of them, this is their first time being exposed to a model of Claude's caliber. And it's kind of mind-blowing for them." The people described are attorneys, most of whom aren't following the latest AI advancements, according to the speaker, Steno CTO Dan Anderson. Their exposure came through Steno's transcript analysis platform built on Claude 3 Opus, Transcript Genius.